**Q: I like to stay in the loop on big migrations. Where does the post-parity burndown pause for me, and what will I be looking at when it does?**

There is an explicit stop before anything merges. Anthropic's Claude Code Migration Kit ends the working part of its post-parity burndown prompt, `prompts/06-post-parity.md`, by telling Claude to stop and show you two things. One is the classification table, which sorts each `BUG(port)`, `TODO(port)` and `PERF(port)` marker into "fix now" or "document and close". The other is the per-fix parity results, from the parity referee re-run for each fix. The prompt, written in the user's voice, states the condition plainly: "nothing merges until I sign off."